**Legacy ZDR and storage at rest**

Legacy ZDR (legacy zero data retention) is a Claude API data handling arrangement about storage at rest. Once the API response has been returned, Anthropic does not store the customer's prompts or the responses. The commitment has exceptions for cases where storage is needed to comply with law or to combat misuse. Anthropic's zero data retention article on privacy.claude.com explains what is still retained under a ZDR agreement.